# Access notes: what guards an EFS bucket, and what doesn't

With customer-owned storage for Enterprise Frontier Safeguards (EFS, beta), Transcripts and Safety Case files live in an Amazon S3 bucket in your AWS account. The setup file adds protections, and it helps to know where they end.

## Built into the bucket

Public access is blocked and ACLs are disabled through `BucketOwnerEnforced`. Default encryption uses the bucket's KMS key, identified by key ARN, with S3 Bucket Key enabled. Versioning is on, while S3 Object Lock is off.

The bucket policy rejects non-TLS requests, denies permanent deletion of object versions under `slab/`, and allows Amazon S3 to deliver inventory reports. It also turns away any IAM role named with the prefix `anthropic-efs-` unless that role belongs to this setup. A deployment role called `anthropic-efs-deployer` would therefore be refused; keep that string out of your own role names and paths.

## Left to you

People inside the account remain powerful. Someone able to create IAM roles, or holding broad Amazon S3 and AWS KMS permissions, can read the Transcripts and Safety Case files, delete files, and sever Anthropic's access.

This matters most when other teams work in the account or it holds several buckets. Sharing is permitted, even across Anthropic organizations, provided each organization has its own bucket and KMS key and each bucket has its own CloudFormation stack or Terraform folder.